Daniel leads his lab's reading group on Thursday and has been assigned a dense paper on reinforcement learning. The abstract told him little. He needs to understand the method, discuss the charts, and suggest what the group should read next.

With the Lacuna Research connector, which gives Claude access to a knowledge graph of machine learning and AI research, Claude can read four things for a paper: its summary, its figures, its full text and its related papers. Each one matches a part of Daniel's preparation. The summary offers a first orientation, the full text holds the details of the method, the figures cover the charts, and the related papers give candidates for the following week. He can point Claude to the paper with its arXiv ID, DOI or OpenReview link and then ask his questions.